**`VaultCreateParams.builder()` with `displayName` and `metadata`**

`VaultCreateParams.builder()` assembles the request that `client.beta().vaults().create` sends to make a vault in Claude Managed Agents, a beta feature of the Anthropic Java SDK. Vaults hold credentials for MCP servers. `displayName` gives the vault a readable name, and `metadata` accepts a `VaultCreateParams.Metadata` object made with its own builder. The example names a vault "Alice" and stores one metadata entry.

```java
var vault = client.beta().vaults().create(VaultCreateParams.builder()
    .displayName("Alice")
    .metadata(VaultCreateParams.Metadata.builder()
        .putAdditionalProperty("external_user_id", JsonValue.from("usr_abc123"))
        .build())
    .build());
```